**On message threads, how do I apply an async tool fix that involves changing `tools` or rewriting earlier messages?**

Make the change in your own copy of the conversation, then replay that copy in a new create request. This is how the Claude Messages API handles such fixes on a message thread, for example when you turn async calls into ordinary calls or rename a custom tool called `wait`.

A missing wait tool is a typical case. A continue request on a thread can't send `tools`, so it has no way to declare the wait tool. If you see `a request with a running or late result needs an entry for the wait tool`, send a new create request that replays the conversation and declares the wait tool in `tools`.